A front-end developer plans to restructure how a component stores its state and worries that every automated check tied to that component will break, even though the user sees the same screen.

The Verifiable React sample in Anthropic's anthropics/cwc-workshops repository avoids this by treating the DOM as the machine-readable surface. Every component emits `data-verify-*` attributes that describe its state:

```html
<section data-verify-unit="TodoApp" data-verify-total="3"
         data-verify-done="1" data-verify-active="2" data-verify-filter="all">
```

Verifiers and agents read this DOM contract instead of React internals. The surface therefore stays stable across refactors, and the internals can be rewritten freely as long as the contract holds. The helpers live in `src/verify/core/contract.ts`, and the sample provides a `verifyAttrs()` helper. A developer following this pattern keeps the attributes intact while changing the code behind them.